**Where should eval results for a Claude app be written?**

*Starting an eval from scratch for one flow in my Claude app. Is there a conventional output folder? A teammate already has her own results layout for another flow. Does she have to migrate?*

For a fresh start, the default is `.claude/hillclimb/<flow>/baseline/`, where `<flow>` names the flow being measured. If you later run the hillclimb loop to iterate on the app, it adds sibling directories under that same parent:

```
.claude/hillclimb/<flow>/
  baseline/
  v1/
  v2/
```

Your teammate can keep the layout she likes. The condition is that each case carries its full transcript, `usage`, cost and grade, and that all four come from the same model call.